**Can I measure what skills cost and whether anyone uses our plugins via the Claude Enterprise Analytics API?**

Yes to both. The Analytics API is the programmatic route to Claude Enterprise usage and cost data, and within it skills report their own usage and cost. Plugin adoption is tracked through new endpoints that Anthropic announced on July 2, 2026, and the endpoints announced that day also track artifact creation. An IT or finance team can pull these figures into its existing reporting systems together with the rest of its Claude usage and cost data, which can be filtered by date range, team, product or model.